People who want to work with their PostHog product data by talking to Claude, and to query, analyze and manage their PostHog insights that way, can look on the Claude marketplace at claude.com. The entry there that serves this purpose is named PostHog, a connector whose page offers an "Add to Claude" option.